**Disable or Delete? Both show up for the legacy workspace key we just replaced on Claude Platform, and I'm unsure which to click.**

Use both, in that order. On the API keys page in the Claude Console (`platform.claude.com/keys/api-keys`), disable the old workspace key, check that your integration's requests still succeed, and then delete it. The order matters because **Delete** is permanent, while **Disable** can be undone with **Re-enable** if something turns out to still depend on the old key. One condition applies to that fallback: a key can't be re-enabled while **Allow creating new API keys** is turned off. After deletion, the Admin API's List API Keys still shows the key with `status: "archived"`.